At Noor's agency, feature branches merge into `develop` rather than the repository's default branch. A comparison against the default branch would drag in weeks of other people's work, and on her fresh clone she hasn't even checked out `develop`.

Ultrareview, Claude Code's research preview for cloud-based multi-agent bug review, compares against the default branch unless it is given another base. Noor passes the branch name:

```text
/code-review ultra develop
```

Her current branch is now reviewed against `develop`. She doesn't have to fetch or check out that branch first, because the base doesn't need to exist in the local clone: Claude Code fetches it from `origin`.

Typos are handled too. If she types `devlop` by mistake, the error from Claude Code suggests the closest branch name, and she can rerun the command with the right spelling.